An aquarium-supply retailer has a tank-care assistant on Claude Managed Agents. Its agent, the stored and versioned configuration, sets a model, an effort level and an inference geography pin. A developer swaps in `claude-opus-5-6` for one session and assumes the other two settings come along.

They do not. In an `agent_with_overrides` object, which changes configuration for a single session, a `model` override replaces the agent's whole `model` object. With no `effort` in the override, the session uses that model's default effort level. With no `inference_geo`, the pin is cleared and the workspace's default inference geo applies. The fix in Python is to restate both values:

```python
session = client.beta.sessions.create(
    agent={
        "type": "agent_with_overrides",
        "id": agent.id,
        "model": {
            "id": "claude-opus-5-6",
            "effort": wanted_effort,
            "inference_geo": wanted_geo,
        },
    },
    environment_id=environment_id,
)
```

An unsupported effort level returns 400, and the geo is validated against the workspace's `allowed_inference_geos` at session create.